`mcpServersDelivery` controls how the Claude Agent SDK for TypeScript hands the `mcpServers` option to Claude Code. Version 0.3.326 added the value `'initialize'`, which sends the servers in the initialize request instead of on Claude Code's command line and needs the bundled Claude Code or newer.

```ts
mcpServersDelivery: 'initialize'
```

That release also deprecated `'argv'`, the command-line delivery that was then the default, and announced that a future release would default to `'initialize'`. Apps running an older Claude Code were told to update it or set `'argv'`. The default changed in 0.3.333.